Sampling, log and progress notifications, and roots are three Model Context Protocol (MCP) topics that Claude Academy teaches in pairs of lessons. A lesson on the topic comes first and a walkthrough lesson comes next, so "Roots" leads into "Roots walkthrough", for example. Anyone looking for these pairs will find them under the heading "Core MCP features" in the course "Model Context Protocol: Advanced Topics".